The body of `analysis_markdown`, as the Clinical Trial Forecast skill's `trial_checklist_condense` prompt specifies it, has one section per worker group, in the order given by the `{{group_titles}}` placeholder. Each one is a tight narrative of what the answered items established, with numbers, citations, and the confidence level wherever it is not high. Where items returned tabular data, a short table is added. The prompt's examples of such data are arms and doses, endpoints, per-arm responder n/N, adverse event (AE) rates and discrepancies.